Attribution lines are printed by `prefix_diff.py`, the Python diff tool for the Claude API's preserved-thinking migration, whenever two consecutive captured requests mismatch. Each one gives the site of the edit and the first character that changed:

```text
system[0] changed at char 53: "... Be concise." -> "... Be concise. Current time: 2026-09-02T15:04:05Z."
```

Here the site is `system[0]` and the divergence begins at char 53. On models with preserved thinking, such as Claude Opus 5.5, an edit like this invalidates the replayed `thinking` blocks after it. Because these lines quote the changed content, the script's output is not safe to share.